**One large file, many topics**

Hannah, a research analyst, has an annual report in a Markdown file that covers several departments. A question usually concerns only one department, yet her script treats the whole file as a single block of text.

Step 1 of the RAG (Retrieval-Augmented Generation) flow in the Claude Academy course "Claude with Amazon Bedrock" addresses this. It loads the source document and chunks it by section, which means breaking it into logical sections that can be processed independently. In Python:

```python
with open("./report.md", "r") as f:
    text = f.read()

chunks = chunk_by_section(text)
```

The `with` block reads the contents of `./report.md` into `text`, and the course's `chunk_by_section` function splits that text into `chunks`. Each department's section of Hannah's report can then receive its own embedding, a numerical vector, in step 2 of the flow.